Claude Cowork, as Lina Ochman describes it, is a new way of working that brings AI and agents into common small business tools such as Microsoft 365, PayPal and Intuit QuickBooks. Ochman, Anthropic's Head of U.S. SMB, wrote in September 2026 that getting started with it was the hardest part for many attendees of the Claude SMB Tour workshops, with an often steep learning curve. Once they set it up and implemented a first workflow, such as a virtual chief-of-staff or payroll automation, she said the impact was near instant.